The Claude for Small Business plugin has Claude prepare work and show what it found, such as a cash forecast, a reconciliation or draft payment reminders. It leaves the big decisions with people. What to charge, what to sign and what to send the accountant are calls for the business owner and the professionals they work with to make.